**How to move from an App Store subscription to a direct Claude subscription**

Some people pay for Claude through an App Store, on either iOS or Android. One limit of that arrangement is that App Store subscribers can't take advantage of Claude promotions at this time. The restriction covers both platforms. If you would like a direct subscription instead, the change is made by canceling and resubscribing.

1. Cancel your App Store subscription, whether it is on iOS or Android.
2. Wait until the current subscription term ends. The resubscription comes after that point.
3. Subscribe again, this time directly with Claude.

**What the switch means for promotions**

Moving to a direct subscription shouldn't be treated as a route to a discount. Claude coupons and promotions are generally reserved for users who are trying a paid plan for the first time. A person who has been a paid subscriber in the past is ineligible even when no subscription is currently running, and a past subscription is one of the causes of the error "This promotion is not available for your account." Someone leaving an App Store subscription has already paid for Claude, so that history matters when a promotion is attempted after resubscribing.